**`claude_project_id` in transcript responses, and empty tags**

`claude_project_id` names the project of a remote session in the Claude Compliance API's list endpoint (Claude Enterprise), but in the transcript response it is `null` every time. That matters when `tags` is `{}`. The empty object can mean the session was never tagged, or reflect other cases, among them project membership, storage under a customer-managed encryption key, or an organization that isn't eligible for tags. To test for project membership, look the session up through `GET /v1/compliance/apps/sessions/remote`.